**Where's the task budget setting in Claude Code? Couldn't find one in Cowork either.**

Neither product has one. Task budgets aren't available in Claude Code, Cowork, or Claude Managed Agents. The feature, an advisory token allowance that Claude paces a full agentic loop against, is a beta of the Messages API. There you set `output_config.task_budget`, send the `task-budgets-2026-03-13` header, and use a supported model such as Claude Opus 5.6.

For Claude Managed Agents, the way to cap spend is a different feature called session budgets. Watch the units, because a task budget counts tokens while a Managed Agents budget's amount is in cents: "500" means $5.